Your network team hands over its copy of the forward proxy's root certificate authority (CA) certificate, and you need it ready for a Claude Enterprise MCP tunnel image build. Check that it is in PEM format and that neither a private key nor an additional CA came with it. Start from an empty directory, which will also hold the Dockerfile, and save the certificate there under the name `forward-proxy-ca.crt`.